`Helps with documents`, `Processes data` and `Does stuff with files` are examples of vague Agent Skill descriptions, and authors should avoid text like them. Claude uses the `description` field to choose among available Skills, so the field should say specifically what the Skill does and when to use it. None of the three names a concrete capability or a trigger.

```yaml
description: Helps with documents
```